**Q: Setup steps for the "Agents that remember" workshop?**

Clone the anthropics/cwc-workshops repository, move into the workshop's folder, copy the example environment file, and add your `ANTHROPIC_API_KEY` to `.env`:

```bash
cd cwc-workshops/agents-that-remember
cp .env.example .env          # open .env and add your ANTHROPIC_API_KEY
```

Next, wait for your organization to be added to the research preview. The workshop marks this as important: you must be opted into the research preview before the bootstrap step. Once you are in, run the bootstrap script and load the variables it writes:

```bash
./scripts/bootstrap.sh
source .bootstrap-vars
```

These are the setup commands for Code with Claude 2026 Workshop W3, which is unmaintained sample code.